**Q: Experienced media buyer here. My understanding is that Markifact's X Ads plugin for Claude can touch budgets and targeting, but won't apply anything without my sign-off. Correct?**

That matches how the plugin is described. The Claude marketplace listing for X Ads by Markifact says that Markifact's X Ads (Twitter Ads) MCP, the Model Context Protocol connector behind the plugin, manages budgets, targeting and audiences, and that it pulls reports. On sign-off, the listing's wording is direct: "Every change waits for your approval." A budget adjustment, a targeting edit or an audience update made through the plugin is a change, so by Markifact's account each one stays pending until you approve it.